`.Valid()` is the method for handling optional data in Anthropic Go SDK responses. It is called on a property's entry in the response struct's `JSON` metadata field, and it returns true when three conditions hold: the field is present, it is not `null`, and it was unmarshaled successfully. A false result means the matching struct field contains its zero value. Here `Animal` is an example response struct:

```go
raw := `{"owners": 1, "name": null}`

var res Animal
json.Unmarshal([]byte(raw), &res)

res.JSON.Owners.Valid() // true
res.JSON.Name.Valid()   // false, res.Name is ""
res.JSON.Age.Valid()    // false, res.Age is 0
```